A developer at a small appliance retailer wants to build a bot that explains fault codes to customers. While browsing Anthropic's single-agent-loop-kit repository on GitHub, she finds `examples/support-desk/app/prompts/diagnostics.md` and considers pasting it into her own project.

The example's README advises against that. The file is the prompt for the device diagnostics specialist at Tamberwick Home, a made-up company, and it begins "You are the device diagnostics specialist at Tamberwick Home." It belongs to `app/`, the support desk as it starts: a router plus six subagents, each with its own prompt, tools and context. That folder is the "before" system. It exists to be audited, its gaps were left in, and it should not be copied as a starting point. She can use it to try the kit by following `RUNBOOK.md`, then read `ANSWER-KEY.md` after the audit.